An advertiser emails Marcus, an account manager at an ad network, to ask why a banner was turned down. Marcus wants to point to the specific rule, and to be sure that the same facts about the banner would lead to the same answer tomorrow.

The rule engine in Anthropic's "Content policy enforcement with Claude" cookbook is built for that. It is about 200 lines of plain Python and makes no model calls. Its inputs are the rules compiled from the written policy and the typed fields that Claude extracted from the submission.

It applies the rules to those fields and returns the verdict with a trace showing which rules fired and why. The cookbook describes its behavior as "Same inputs, same verdict, every time." The code is in `engine.py`, and the trace is what Marcus would consult for his reply.